The Claude Platform Compliance API exists, by Anthropic's account, because organizations in regulated industries need detailed records of "who accessed what, when, and what changed." Anthropic gives financial services, healthcare and legal as examples of such industries. Its March 30, 2026 announcement adds that compliance teams without programmatic access to this data need to rely on manual exports and periodic reviews, which it says don't scale.